Anthropic's Code Modernization Playbook cites a McKinsey figure on how developers spend their time. According to McKinsey, the average developer spends 17.3 hours each week dealing with technical debt, bad code and maintenance tasks such as debugging and refactoring instead of building. The playbook uses the number to introduce decreasing developer productivity, the first of three trends that it says are blocking digital transformation.